"Measures to Minimize Bias: Randomization and Blinding" is the title of protocol Section 6.4 in the clinical-trial-protocol skill from Anthropic's anthropics/healthcare repository. Its length target is 50 lines. The guidance branches by trial design: one set of instructions applies if the trial is randomized, another if it is blinded, and a third if it is open-label, so Claude writes the content that matches the study being drafted.